Before anyone clicks a `claude-cli://` link on a new computer, they should start Claude Code interactively on that computer and send a prompt. Doing so causes Claude Code to register its handler for the `claude-cli://` scheme. Deep links depend on this registration, so a teammate who receives a shared link needs to have completed the step on their own machine.